**File checks on claude.ai: questions from a platform owner**

**What is the feature for?**
File checks, part of Inference hooks, give an organization's AI security server the details of a file that a member uploads on claude.ai. The server can allow or deny the upload before the file is stored or reaches Claude.

**Can every organization enable it?**
No. It's a beta for Claude Enterprise organizations, and some of them are excluded. Organizations on a HIPAA-ready Enterprise plan are one example.

**Do we need a second endpoint or secret?**
No. File checks share the endpoint, the signing secret and the **Failure handling** setting with prompt checks. Shadow mode, the rollout percentage and **Limit by role** govern file checks as well.

**What if our server never replies?**
**Failure handling** determines the outcome for the upload.

**We have zero data retention and customer-managed keys. Does the check behave differently?**
Neither one changes how file checks work.

**Does it extend to our other Claude products?**
Products and screens other than chats and projects aren't checked, or aren't always checked. That group consists of Claude Code, Cowork, cloud sessions, the new version of projects, the Files API, Claude Tag and Claude in Chrome. A chat that continues as a cloud session falls into it too. One related case is covered: project documents that Claude Code or Cowork writes from a member's computer while signed in with the member's account.

**Can we describe it internally as a guarantee that blocked files can't reach Claude?**
That would overstate it. A file check covers only some uploads on claude.ai and isn't a hard boundary. A member who is determined to get around it can do so.